# Support thread: compaction succeeded, then every turn returned 400

**Developer:** We use on-demand compaction on the Claude API from Python. The summary request worked and gave us a `compaction` block. The following turn fails validation, saying `compaction` is not one of the expected content block types.

**Support:** That turn is missing the `compact-2026-09-04` beta header, although the message says nothing about headers. Each request carrying the block needs it. Only on the compaction request itself is the omission spelled out, with the text `requires anthropic-beta: compact-2026-09-04`.

**Developer:** Header added. Now we get `messages.0.content.0.compaction.citations: Extra inputs are not permitted`.

**Support:** Your block has gained fields that the API never returned, here `citations: null`. A plain `model_dump()` adds them. Use `client.beta.messages`, or serialize with `to_dict()` or `model_dump(exclude_none=True)`, so the block goes back exactly as it arrived.

**Developer:** Fixed. After a second compaction there is another 400.

**Support:** You are sending both blocks. A request may hold one, the newest.

**Developer:** Can we branch on a code instead of message text?

**Support:** Sometimes. Read `error.details.error_code`:

| Code | Status | Response |
| --- | --- | --- |
| `compaction_unavailable` | 529 `overloaded_error` | Transient trouble producing or reading a block; retry |
| `compaction_block_misplaced` | 400 | Delete summarized messages ahead of the block |
| `compaction_signature_invalid`, `compaction_content_mismatch` | 400 | Resend the unmodified block |
| `compaction_nothing_to_summarize` | 400 | Include a `user` or `assistant` message |

Some 400s have no code. A parameter error, for instance a field that cannot accompany `compaction`, comes with a message alone.